Marisol, a sales director, hopes to search customer account records together with chat and email before her calls. Looking through the plugin's default setup, she finds nothing for the system where her team keeps those records.

That gap is expected in the Enterprise Search plugin of anthropics/knowledge-work-plugins. The plugin has a category for customer relationship management tools, CRM, with the placeholder `~~CRM`, but its connector table marks the included server as "not pre-configured". It is the only one of the plugin's seven categories without an included server.

Salesforce and HubSpot are listed as options for CRM. To use one, Marisol would connect an MCP server for it, the component that links a tool to the plugin. The plugin is tool-agnostic, so any MCP server in the CRM category works, and `~~CRM` then stands for the tool she connected.